**curl command to revoke a Claude API key?**

No SDK, just a shell. Do I need a JSON payload?

**Answer:** No payload is needed. The Claude API's Revoke API Key endpoint takes a POST with an empty body, and the key's ID goes in the URL:

```bash
curl https://api.anthropic.com/v1/organizations/api_keys/$API_KEY_ID/revoke \
    -X POST \
    -H 'Content-Length: 0' \
    -H 'anthropic-version: 2026-10-21' \
    -H "Authorization: Bearer $ANTHROPIC_API_KEY"
```

Set `$API_KEY_ID` to the ID of the key being revoked, such as `apikey_01BcDeFgHjKmNpQrStUvWxYz`. The separate variable `$ANTHROPIC_API_KEY` supplies the bearer credential in the `Authorization` header. Running this is permanent and irreversible: the key's `status` becomes `archived` and requests using it are refused. Should the command return a 5xx error, run it again, since the key might still work.